Requests that leave effort unset drop from `high` to `medium` when they move from Claude Sonnet 5.5 to the current Sonnet on the Claude API. On the newer model there is also no way to stop thinking; `between_tools`, the value that did so on 5.5, gets a 400. The bill per token is unchanged at $2 per million input tokens, $10 per million output tokens and $0.10 per million cache-read tokens. This model, with 1M context and 128K max output, is Claude Sonnet 5.6.